An operations analyst reading her company's log records sees a paralegal's skill flagged with a warning, even though its written instructions look harmless. The skill ships with a `.docm` template, and she wants to know whether something malicious was found.

The file type alone can produce that flag. In Claude Desktop on third-party (3P), skill scanning can't open programs, compiled libraries, archives, or Office files that can hold macros, such as `.docm`. When the rest of a skill or plugin passes but it contains one of these, the result is **Caution**. The scan record, which the app sends to the organization's OpenTelemetry collector, then has a summary beginning with "The scan couldn’t open every file." Such skills save from version 20.3155.0, and uploaded plugins from 20.10192.0. That opening sentence tells the analyst that the template's contents went unchecked.